**Q: In a business summary from the commercial-legal stakeholder-summary skill, where does the list of approvers who haven't been contacted go, and what does it look like?**

A: The skill, from Anthropic's claude-for-legal repository, puts a short reconciliation block above the action checklist and below the "catch" paragraph, the one that tells the stakeholder what might surprise them later. The template is:

```markdown
**Escalation status:** [M] of [N] escalation targets routed. The following have not been routed and require action:
- [Approver name] — [one line on the finding that named them]
- [Approver name] — [one line]
```

N is the number of approvers that the contract review named, and M is the number of `escalation-flagger` drafts that exist. Each unrouted approver gets a bullet with one line on the finding that named them.